`compute_max_api_fit(native_w, native_h)` is Anthropic's example Python function, from its May 13, 2026 computer use guide, for finding the largest screenshot size within Claude's API limits at the native aspect ratio. It derives dimensions from the pixel budget, caps the longer edge, never upscales beyond native size, and returns integers. The constants shown are for the Claude 4.6 family; Opus 4.7 uses 2576 and 3.75 MP.

```python
import math

# 1568 for 4.6 family, 2576 for Opus 4.7
MAX_LONG_EDGE = 1568

# 1.15MP for 4.6 family, 3.75MP for Opus 4.7
MAX_PIXELS = 1_150_000

def compute_max_api_fit(native_w, native_h):
    """Compute the largest resolution that fits API limits
    while preserving aspect ratio."""
    aspect = native_w / native_h

    # Compute max dimensions from pixel budget
    h_from_pixels = math.sqrt(MAX_PIXELS / aspect)
    w_from_pixels = h_from_pixels * aspect

    # Apply long edge constraint
    if native_w >= native_h:
        w = min(w_from_pixels, MAX_LONG_EDGE)
        h = w / aspect
    else:
        h = min(h_from_pixels, MAX_LONG_EDGE)
        w = h * aspect

    # Never upscale beyond native
    w = min(w, native_w)
    h = min(h, native_h)

    return int(w), int(h)
```